Claude drafted a follow-up message to a supplier for Helen, a purchasing officer, and showed it on a card in her Cowork project. She wanted to confirm prices with her manager first and didn't want the message going out while she kept chatting about other things.

Helen selects **Not now** on the card, which puts the draft aside. With her next message, Claude is told not to send it unless she asks for that. Once the prices are confirmed, she asks Claude to send it.

This applies in organizations that deploy Claude Desktop with their own model provider and have turned on the project coordinator, as her company has.